**Q: I thought the Claude SDK message thread helper strips old `cache_control` markers. So why did my new thread, built from `thread.params`, fail with "a maximum of 4 blocks with cache_control"?**

The stripping doesn't cover that case. In the message threads beta (`message-threads-2026-08-12`), the helper drops the prompt caching breakpoints of earlier turns when it resends those turns itself, as in a replay or a fork's first turn. A thread started from the params, which hold the fields and full conversation, sends every message exactly as you gave it, `cache_control` breakpoints included.

The limit is 4 breakpoints. Going over returns a 400 error with the code `thread_unsupported_request`. Before you pass the params to the method that creates a helper, remove enough breakpoints to stay within 4.